**How do I detect in code that an advisor consultation hasn't happened yet?**

*I planned to check for `stop_reason == "pause_turn"`. Good enough?*

That check misses one case. With Claude's advisor tool (beta, Messages API), a call is pending when the response contains the advisor's `server_tool_use` block but no `advisor_tool_result` for it. Comparing each block's `id` against the results' `tool_use_id` values finds that directly.

Two stop reasons can come with a pending call. One is `"pause_turn"`. The other is `"tool_use"`, which occurs when the executor model also called one of your own client tools in the same turn. In either situation, keep the advisor tool in `tools` on the next request so that the API can run the outstanding call.